**I'm new to this. When Claude Code runs a cloud session or reviews a pull request, does it reach my repo from my laptop's network?**

No. Claude Code cloud sessions in Anthropic-hosted environments connect to your repositories from Anthropic-managed infrastructure, and so does Code Review. The connections your repository host sees come from Anthropic's side, so allowing only your office or laptop address doesn't cover them.

This matters when access to your repositories is restricted by IP address or sits behind a firewall. A GitHub Enterprise Cloud organization with IP restrictions, or a firewalled GitHub Enterprise Server instance, has to admit Anthropic's outbound IP addresses. For cloud sessions, this description applies to Anthropic-hosted environments, and a self-hosted environment has its own network paths.